**If I `/cd` into a repo I just cloned, could its settings switch on hooks or permissions without my seeing them?**

You get to review them first. In Claude Code v2.1.246 and later, when `/cd` points at a directory you haven't trusted yet, the trust prompt spells out what that directory's settings would activate: allow rules, additional directories, hooks, and helper commands. Read through that list before accepting. Declining is safe for your current work, because the session simply remains in the directory it was already in. On versions older than v2.1.246, the prompt didn't include this list.